A client that already downloads files from Claude Managed Agents (beta) sessions needs no new retrieval code when it switches to `user.define_outcome`, the event that sets a rubric-graded goal. Artifacts from graded work arrive the way other session files do: the agent writes to `/mnt/session/outputs/`, and the client uses the Files API scoped by the session ID. This shared path is called session outputs. Its directory is missing on self-hosted sandboxes.